`/client-comms-log`, part of the legal-clinic plugin in Anthropic's anthropics/claude-for-legal repository, ties its communications log to two needs of a law school clinic. One is continuity at handoff: the next semester's student takes over the case, reads the log and does not re-ask the client questions already answered. The other is file retention. According to the skill, law school clinics have obligations to maintain complete client files, and communication history is part of those files.